Two of the uplift overrides in the code-modernization plugin's `modernize-brief` command concern shared code during an uplift, a same-stack version bump. A dependency delta that every consumer shares, such as an ORM major version or `javax` to `jakarta`, forces a coordinated cut: it gets its own cross-cutting phase rather than an incremental leaf-first one. A shared node with consumers outside the scope needs an explicit decision in the phase that touches it. The options are to keep it buildable for old and new consumers (multi-targeting, publishing both), widen the scope to include the consumers, or schedule the break. Silent in-place migration is never allowed.